Claude Haiku 5.5 charges a higher set of prices on any request whose prompt is over 100,000 tokens. Prompt length means all input tokens in the request, and that total includes cache reads and cache writes from prompt caching. As a result, caching part of the prompt does not keep a request below the threshold, and the higher prices apply even when some of the prompt is a cache hit. On the Batch API, input costs $0.05 per million tokens up to the threshold and $0.25 above it.